**Q: My tools are all registered, but nothing starts. What's the last bit of code that actually runs a TypeScript MCP server over stdio?**

Pass a factory function to `serveStdio`. In the TypeScript Model Context Protocol SDK, the factory is a function that creates an `McpServer`, registers the tools on it and returns it. The MCP weather example server calls its factory `buildServer`:

```typescript
function buildServer(): McpServer {
  const server = new McpServer({ name: "weather", version: "1.0.0" });
  // server.registerTool(...) calls go here
  return server;
}

serveStdio(buildServer, {
  onerror: (error) => {
    console.error("Weather MCP Server error:", error);
  },
});
console.error("Weather MCP Server running on stdio");
```

The first argument is the function itself, not a server instance. The second is an options object whose `onerror` callback logs errors. Both messages use `console.error`, since a stdio server must never write to stdout, which would corrupt the JSON-RPC messages.